Before signing a contract, a freelance consultant is scoping a job for a hotel chain. The client wants a Zoom chat bot on its website, in both of its phone apps, and fed with help articles from another system. She needs to know whether one reference covers all of it.

The `build-zoom-virtual-agent` skill does. It is part of the partner-built Zoom plugin for Claude in the `anthropics/knowledge-work-plugins` repository, and it gives background reference for Zoom Virtual Agent across four areas:

- web campaign/chat embeds
- Android WebView wrappers
- iOS WKWebView wrappers
- knowledge-base sync and custom API ingestion

WebView and WKWebView are the components that show web content inside an Android or iOS app. The hotel's website matches the first area, the two apps match the second and third, and the help articles match the fourth.